# Decision guide: where to put extra instructions from the Claude Code command line

Claude Code has separate flags for adding to the default system prompt, adding to subagent system prompts, and defining new subagents. Pick by who should receive the text.

**The text belongs in the default system prompt.** Use `--append-system-prompt` for a short rule or `--append-system-prompt-file` to load it from a file. Both add to the end of the default prompt.

```bash
claude --append-system-prompt "Always use TypeScript"
claude --append-system-prompt-file ./extra-rules.txt
```

**Every subagent should get the text.** Use `--append-subagent-system-prompt` on v2.1.205 or later. It reaches nested subagents too. A forked subagent is the exception, since it reuses the prompt of the conversation itself. The flag applies only in non-interactive mode with `-p`.

```bash
claude -p --append-subagent-system-prompt "Cite file paths in every answer" "query"
```

**The subagent text is long.** Switch to `--append-subagent-system-prompt-file`, which reads it from a file and is likewise limited to `-p` runs. Choose one of the two subagent flags, because they can't be combined.

```bash
claude -p --append-subagent-system-prompt-file ./subagent-rules.txt "query"
```

**You need a new subagent with its own prompt.** Define it on the fly by passing JSON to `--agents`:

```bash
claude --agents '{"reviewer":{"description":"Reviews code","prompt":"You are a code reviewer"}}'
```

Here `reviewer` is the custom subagent being defined. When the run uses `--print`, the value of `--agents` may instead be the path to a JSON file containing the object. That file form requires Claude Code v2.1.281 or later.